A law firm's admin timeline shows an odd row: a connector request approved for zero people. The developer built the timeline from the Activity Feed, the Compliance API's record of events, for the firm's Claude Enterprise organization.

The row fits the removal of a block, the setting that bars a connector from requests. The `admin_connector_request_resolved` activity never states that a block was set or removed. Setting a block is recorded with `decision` as `dismissed`, the value a denial also uses. Removing a block on its own is recorded as `approved` with a `resolved_count` of `0`, where that count is the number of waiting members answered.

The timeline should avoid treating every `dismissed` row as a plain denial. To see which connectors are blocked, call `GET /v1/organizations/connector_request_blocks` in the Connectors API, a beta that requires `anthropic-beta: ce-connectors-2026-09-16` and is unavailable with HIPAA readiness enabled.